Version v2.1.232 marks a change in how the Claude apps gateway treats bad matcher values in `gateway.yaml`. Earlier versions started even when a policy's `match` block or the `admin_groups` list held empty or malformed values. That had two risky effects. A policy with an empty `email_domain` and no `groups` list matched every authenticated user, and an empty entry in `admin_groups` could grant admin access. From v2.1.232, these values stop the gateway at boot with an error that names the field.